**Q: I fixed the JSON error that Claude Code reported for `--agents`, reran, and got a completely different complaint. Why didn't it list everything at once?**

Claude Code validates `--agents` with ordered checks and stops at the first one that fails, so a second kind of problem shows up only after you fix the first. The order is:

1. **Parsing.** A value that begins with `{` but isn't valid JSON, or an `--agents` file whose contents don't parse, gives one `invalid JSON:` line carrying the JSON parser's own message.
2. **Schema.** An agent definition that doesn't match the schema for CLI-defined subagents gives one line per problem.
3. **Names.** An agent name that starts with `-` gives `<name>: agent names must not start with '-'`.

These lines follow `Error: Invalid --agents configuration:`.